Lloyd Hilton, Head of Hg Catalyst, said that "Claude in Excel powered by Claude Opus 4.6 represents a significant leap forward," citing work from due diligence to financial modeling in which it took unstructured data and automated complex analysis with minimal prompting. Ben Letalik, Sr. Director of Digital Transformation & Innovation at BCI, one of Canada's largest institutional investors, praised Claude Opus 4.6's speed, precision, and capacity for complex tasks like multi-tab analysis in Claude in Excel. Both were quoted by Anthropic on February 5, 2026.